A developer who sends an unchanged prompt to Claude Haiku 5.5 after moving from Claude Haiku 4.5 will see a token count roughly 30 percent larger, with the exact figure depending on what the text contains. Request bodies, response bodies, and streaming events look as they did before, so the format is not the cause. The difference comes from the tokenizer, which in Claude Haiku 5.5 is the one that Claude 4.7 and later models use.